**Where the Anthropic Java SDK gets its credential and base URL**

Every Anthropic Java SDK client needs two things before it can reach the Claude API: an address to send requests to and a credential to present. Three options cover these, and each can be set through a builder method, a JVM system property or an environment variable.

| Setting | In code | As a system property | As an environment variable | When unset |
| --- | --- | --- | --- | --- |
| API key | `apiKey()` | `anthropic.apiKey` | `ANTHROPIC_API_KEY` | No default |
| Access token | `authToken()` | `anthropic.authToken` | `ANTHROPIC_AUTH_TOKEN` | No default |
| Base URL | `baseUrl()` | `anthropic.baseUrl` | `ANTHROPIC_BASE_URL` | `"https://api.anthropic.com"` |

Only the base URL has a default value. The two credential options start empty.

When a system property and its matching environment variable are both present, the system property is the one that counts. A process started with `anthropic.baseUrl` set will use that value even if `ANTHROPIC_BASE_URL` holds a different address.

That ordering might suggest that system properties are the natural home for secrets, but a property passed with the `-D` flag sits on the command line, and other users of the same computer might be able to read it there. For a credential supplied from outside the code, the environment variable is the right channel: set `ANTHROPIC_API_KEY` rather than launching with `-Danthropic.apiKey=...`.

The two credential options hold different kinds of value. `apiKey()` takes a Developer API key. `authToken()` takes an access token, for example one issued by Workload Identity Federation. A client configured by hand with a key looks like this:

```java
import com.anthropic.client.AnthropicClient;
import com.anthropic.client.okhttp.AnthropicOkHttpClient;

AnthropicClient client = AnthropicOkHttpClient.builder()
    .apiKey("my-anthropic-api-key")
    .build();
```